**Four mistaken assumptions about giving PDFs to Claude**

*"Claude only sees the text layer."* PDF support on the Claude API covers pictures, charts and tables as well as text. That range is why it suits financial reports, where charts and tables need interpreting. It also serves for extracting key information from legal documents, assisting translation, and converting a document's information into structured formats.

*"A PDF is a text task, so image caveats are irrelevant."* The feature relies on Claude's vision capabilities, and each page is processed as an image. PDFs are subject to the same limitations and considerations as any other vision task.

*"One delivery method fits every file."* The right source depends on the PDF. A file hosted online can be referenced by URL. A local file, or one with no URL, goes in as base64-encoded data. A large PDF, or one you will use repeatedly, is best uploaded with the Files API and referenced by its `file_id`, which keeps request payloads small. Your platform determines which of the three kinds you can use.

*"With the Files API, anything under the page limit succeeds."* A small payload does not guarantee success. Requests with large PDFs can fail before the page limit even when the file is referenced by `file_id`. Dense documents, such as those with many small-font pages, complex tables or heavy graphics, can fill the context window first. Splitting the PDF into sections is one remedy to try, and for large files downsampling the embedded images can also help.